**Measuring the effect of context editing from C# without hitting a null**

An application that wants to see what context editing (a Claude API beta) removed from a request reads metadata on the response, not its content blocks. That metadata can be absent, so the first step in the Anthropic C# SDK is a null guard on `BetaMessage.ContextManagement`. Once past the guard, the code iterates `AppliedEdits`, which lists the edits that were applied. The token count for each one is in `ClearedInputTokens`.

```csharp
BetaMessage resp = await client.Beta.Messages.Create(betaParams);
if (resp.ContextManagement is { } ctx)
{
    foreach (var applied in ctx.AppliedEdits)
        Console.WriteLine(applied.ClearedInputTokens);
}
```